**Why a tagged chat can show an empty tag map**

Seeing `{}` where a chat's tags should be is not enough to conclude that the chat is untagged. Anthropic's Compliance API also returns an empty map while the chat is in a project, once `deleted_at` (the deletion timestamp) is set, and when the chat's tags aren't served. When the map does have entries, each pairs a tag key's text with its value's text, taken from the chat alone and never from its project. The field in question is `tags`, returned by the Get chat messages endpoint.